**Briefing: the Glean Dev Docs plugin**

Glean Dev Docs is a plugin listed in the Claude marketplace, at claude.com/marketplace/plugins/glean-dev-docs. Its function is search, and the material it searches is the public developer documentation for Glean. The listing marks the plugin "Anthropic verified."

The marketplace describes the plugin in one sentence: "Search the public Glean developer documentation — APIs, SDKs, MCP, and integration guides for building with Glean." That sentence names four areas of documentation:

- **APIs.** An API, or application programming interface, is the set of calls through which one program uses another.
- **SDKs.** An SDK, or software development kit, is a package of libraries and tools for writing code against a platform.
- **MCP.** The abbreviation stands for Model Context Protocol, a protocol for connecting AI applications to outside tools and data.
- **Integration guides.** These are written instructions for connecting one system to another.

The description ends with the phrase "for building with Glean," which states the purpose of the material. The plugin is aimed at the work of developers who build with Glean, and the documentation it searches is the public set.